Scanning Anthropic's model list, the founder of a freight-routing startup spots Claude Mythos 5.2 marked "Verification required" and assumes that it must be a more capable tier than Claude Fable 5.2. She starts planning her route optimizer around getting hold of it.

The two names refer to one model. Claude Mythos 5.2 is Claude Fable 5.2 for verified organizations, with identical specifications and pricing: a 1M-token context window, 128K tokens of maximum output, and $8 input / $40 output per million tokens. The difference is who may use it. Claude Mythos 5.2 is limited to organizations verified through Anthropic's verification programs, of which the Cyber Verification Program is one example. An organization that has not been verified cannot use `claude-mythos-5-2`, so the founder should evaluate Claude Fable 5.2, whose context size, output limit and cost match what she read for Claude Mythos 5.2.